**Retrying all failed MCP servers at once in Claude Code**

When several Model Context Protocol (MCP) servers are marked as failed or as needing authentication in a Claude Code session, one command can retry them together, so there is no need to reconnect each server from its menu in `/mcp`. That command is `/mcp reconnect all`. It has two conditions: it must be run at the prompt of an interactive terminal session, and the installed Claude Code version must be v2.1.284 or newer.